**Am I right that there's a way to see, and even manage, what Verity by Codacy has picked up about my project?**

Yes, that is the purpose of the `learn` component. The Verity by Codacy plugin in the Claude marketplace accumulates what it describes as durable project knowledge, and `learn` is used to view and manage it. That knowledge comes in four kinds: decisions, patterns, gotchas and conventions. Verity extracts them from past analysis runs on the project. Asking what Verity has learned is one of the situations that the description of `learn` names for its use.